Does each workspace need its own encryption key? On Claude Platform, Claude Platform on AWS, and Claude Models on Google Cloud (Anthropic managed), it does not. The workspace is the unit being protected there, yet the same key may be used for more than one workspace. This is the scoping rule for Anthropic's customer-managed encryption keys (CMEK) on those products. Check your product as well for which data falls under the key, because that differs from one product to another.